**Q: I went through the whole flow to delete our Claude Console organization, typed the confirmation phrase and clicked the last button. How can I tell that it actually worked?**

Look at the upper right corner of your screen. After a Console Admin types "delete [your org name]" in the modal and clicks "Delete this organization," Claude Console displays an "Organization deleted" confirmation there, which tells you the deletion succeeded. If you saw a different message during the flow, such as a prompt to pay an outstanding balance or a note about contacting the Support team, the deletion is blocked until you act on it. Should you regret a completed deletion, Anthropic's Support team can restore the account data, but only within seven days of deletion.